**I expected `message.content` to be a plain string I could print or hand to text-to-speech. How do I pull out Claude's words?**

In a non-streaming Messages API response, `message.content` holds content blocks, each with a `type`, so you gather the text from them. The Claude Cookbook's Python notebook "Low latency voice assistant with ElevenLabs" keeps only the blocks whose `type` is `"text"` and joins their `text` values:

```python
message = anthropic_client.messages.create(
    model="claude-haiku-5-5",
    max_tokens=1000,
    output_config={"effort": "low"},
    messages=[{"role": "user", "content": "Hello, Claude."}],
)
reply = "".join(b.text for b in message.content if b.type == "text")
```

The `if b.type == "text"` filter skips any block of another type, and `reply` ends up as a single string. `anthropic_client` here is an `anthropic.Anthropic` client from the Anthropic Python SDK.